**Using a cheaper model for the easy stage of a workflow**

Pulling claims out of a document is mechanical work, while deciding whether a claim holds up takes judgment. A user of Claude Code who wants a cheaper model on the first job and the strongest model on the second says so in the prompt, and the orchestration script Claude writes can route each stage accordingly. Without such routing, all agents use the model of the session. This per-stage choice belongs to dynamic workflows, the script-driven multi-agent feature of Claude Code CLI v2.1.154 and later.